**Briefing: The Adversity Playbook**

**What it is.** The Adversity Playbook is the output of Skill 6, "Adversity Response Planning" (subtitled "The Adversity Feature"). Skill 6 is a reference file of the scientific-problem-selection skill, which belongs to the Bio-Research plugin in Anthropic's knowledge-work-plugins GitHub repository. It exists to ready researchers for crises that will inevitably come and to help them treat those crises as opportunities.

**The workflow behind it.** Skill 6 runs through four phases, beginning with Anticipate Failure Modes, continuing with Upgrade Opportunities and The Ensemble View, and ending with Historical Examples. "Ensemble" here means the family of possible projects that share a core theme.

**What it contains.** The playbook has three pages.

1. *Anticipated Crises* is a table recording each crisis with its likelihood, impact, timeline and growth opportunity.
2. *Upgrade Strategies* treats each high-priority crisis under five headings: the crisis, a fix strategy, an upgrade strategy that improves the project while fixing it, an alternative path in case the fix doesn't work, and its ensemble position.
3. *Resilience Rituals* sets out habits for the life of the project.

**The rituals.** There are four, each with its own rhythm or trigger.

| Ritual | When | What the researcher does |
|---|---|---|
| Check-in | Weekly | Reviews what went wrong and what was learned |
| Ensemble review | Monthly | Updates the family of possible projects |
| Crisis protocol | When a major setback hits | Takes 2 days to think before acting |
| Growth tracking | No interval given | Documents skills developed through adversity |